`zoomSdk.postMessage()` carries its message as a JSON string in the `payload` field in the Zoom plugin's SDK message passing examples for Zoom Apps Collaborate mode. The sender wraps the state in an object with `type: 'state-sync'` and stringifies it. On the receiving side, an `onMessage` listener runs `JSON.parse(event.payload)` and checks the message's `type` before applying the state.

```javascript
await zoomSdk.postMessage({
  payload: JSON.stringify({ type: 'state-sync', data: state })
});

zoomSdk.addEventListener('onMessage', (event) => {
  const message = JSON.parse(event.payload);
  if (message.type === 'state-sync') {
    applyState(message.data);
  }
});
```